**Q: I've had the Yoti app on my phone for a while. Now Claude is asking me to confirm my age. Can I reuse what's in the app?**

Yoti's Digital ID app is one of the accepted ways to confirm you're 18 or over for Claude, Anthropic's consumer product. If you already have the app, you can share a verified "over 18" attribute from it, which is a confirmation that you are above that age. Yoti is one of the two third-party age verification providers Anthropic works with, alongside Persona. Available options may vary, so the app route might not be offered. The other accepted methods are facial age estimation with a selfie and uploading a photo of an ID.